Priya, a microbiome bioinformatician, once got a confident statistical answer from an AI and had no way to see how it was reached. She would like help she can verify, and she would like to stop supervising every small step of routine analyses.

The Claude Academy course AI Fluency for Scientists (beta) lists three outcomes that speak to her situation. Learners finish able to get help analyzing sensitive data without sharing the data itself. They learn to ask for answers they can check, with the code, the assumptions and the sources shown, which addresses the opaque result that bothered Priya. They also learn to hand off a whole workflow and then test whether the result can be trusted. The course is meant for working life scientists and needs no prior AI experience.